# Content blocks and events in a streamed Messages API response

A response from the Claude Messages API is built from content blocks, often shortened to blocks. Each stretch of Claude's text gets one block, and each tool call gets one block. The block for a tool call has the type `tool_use`. As of September 2026, when Claude Sonnet 5 (`claude-sonnet-5`) was the model used in Claude Academy's lesson on streaming tool calls, current models could also add thinking blocks to a response. That lesson's code ignores them.

Streaming changes how the blocks reach your code. A streamed response comes as a series of server-sent events, which are small JSON messages that each have a `type`. A block and an event are therefore different units: a single `tool_use` block is delivered by several events.

A phone number read aloud is a useful comparison. A friend first says whose number it is, then reads a few digits at a time, pausing wherever they like, and finally says "That's it." A tool call's block follows the same three stages:

| Stage | Event `type` | How many | Role |
|---|---|---|---|
| Open | `content_block_start` | One | Announces the block and names the tool |
| Fill | `content_block_delta` | One or more | Delivers pieces of the tool's input |
| Close | `content_block_stop` | One | Ends the block |

Events at all three stages carry the block's `index`. The order matters to anyone building a user interface: the tool's name comes first and its input follows in pieces, so an app knows which tool Claude chose before it knows the full input.